A food truck owner is busy with a festival weekend and has not answered questions about three transactions that lack a category. He wonders why his month-end paperwork has not arrived anyway. The month-end-prep skill in Anthropic's small-business plugin tells Claude to hold at its Step 6 gate and not export the close packet until the owner acknowledges every flag.

The close packet is the final artifact the owner files or shares with their accountant, and exporting it with open flags bakes errors into the record. The skill lists generating it early, just so the owner has something to look at, as a mistake. He can clear each flag in one of two ways: resolve it ("categorize this as office supplies") or explicitly defer it ("mark that as 'to review later'"). Only then does the export go ahead.